A travel-booking site needs two things: a chat widget that replies quickly to huge numbers of visitors, and a background agent that untangles complicated itinerary changes. The developer assumed cheaper models hold less text and nearly ruled them out.

Size limits don't separate these four Claude models. Claude Fable 5.2, Claude Opus 5.6, Claude Sonnet 5.6, and Claude Haiku 5.5 each have a 1M context window and 128K max output. Price and comparative latency are what differ:

| Model | Input / output per MTok | Latency |
| :---- | :---- | :---- |
| Fable 5.2 | $8 / $40 | Moderate |
| Opus 5.6 | $4 / $20 | Moderate |
| Sonnet 5.6 | $2 / $10 | Fast |
| Haiku 5.5 | From $0.10 / $0.50 | Fastest |

Haiku 5.5 or Sonnet 5.6 are candidates for the widget, and Opus 5.6 for the agent. Actual latency depends on prompt length, output length, and thinking effort.